**I don't have Apollo connected. I'm guessing grow-pipeline can still run?**

Yes, it can. Apollo is a connector on the skill's full path, but the grow-pipeline skill in Anthropic's small-business plugin tells Claude not to treat a missing Apollo connector as a blocker. Web research plus a customer export is a designed path, meaning the skill was built to work that way. With no connectors at all, you upload a customer CSV, Claude combines it with web research, and you get a ranked list and drafted outreach to send by hand, with the log kept in a spreadsheet.